"Opening undefined…" flashes on screen in a birdwatching app whenever its assistant, running on `claude-opus-5-6`, decides to read a sightings page. The code looks for the address in the first event that mentions the tool.

In a streamed Messages API response, a web fetch tool call starts with a `content_block_start` event holding a `server_tool_use` block, the block type for tools that Anthropic runs. That event has an `id` and a `name` but no URL. The URL follows in a `content_block_delta` at the same `index`:

```sse
event: content_block_start
data: {"type": "content_block_start", "index": 1, "content_block": {"type": "server_tool_use", "id": "srvtoolu_xyz789", "name": "web_fetch"}}

event: content_block_delta
data: {"type": "content_block_delta", "index": 1, "delta": {"type": "input_json_delta", "partial_json": "{\"url\":\"https://example.com/article\"}"}}
```

The app should show a generic label at the start event and fill in the address from `partial_json`.